Someone scripting the eval routine for a pharmacy's refill-reminder writer wants one step that turns each round's scores into a web page, and needs to know what that step should call.

The `/claude-api hillclimb` loop, which improves a Claude app through repeated eval rounds, has two HTML report builders. The rule for choosing depends on what is installed: use the full viewer, `shared/evals/report/build-report.mjs`, whenever that file is on disk, and otherwise use `shared/evals/report/build-report-lite.mjs`. Both paths are relative to the claude-api skill's base directory.

Either script runs under `node` or `bun` and takes the flow directory, the folder holding one loop's results:

```
node <skill-dir>/shared/evals/report/build-report.mjs .claude/hillclimb/<flow>/
```

The step therefore checks for the full viewer first and swaps in the lite filename only if it is missing.